A podcast-production service upgrades the server behind its show-notes agents from 0.18.0 to 0.20.0, and the server refuses to start. Looking through the environment, the developer finds a leftover logging variable holding a mistyped exporter name that had never caused trouble.

The typo went unnoticed because self-hosted Claude Managed Agents 0.18.0 ignores `OTEL_LOGS_EXPORTER`. Release 0.20.0 accepts three values for it:

* `otlp`
* `console`
* `none`

With any other value, the 0.20.0 server doesn't start.

The developer can either correct the value to one of those three or unset the variable. Unsetting is the right choice unless the goal is to export the server log. Changing it to `otlp` lets the server start, and it also sends the log to the OpenTelemetry collector, with lines that can identify people.